Drafting his first request to the company warehouse, a junior backend developer stalls on two things: which address to call, and where to find the secret for the login header.

The bigquery-api skill in Anthropic's claude-tag-plugins repository answers both. Every BigQuery REST API endpoint is rooted at `https://bigquery.googleapis.com/bigquery/v2`, and most are project-scoped, continuing with `/projects/{project}/...`.

The skill's reference lists these headers:

```
Authorization: Bearer ${BQ_TOKEN}
Content-Type: application/json      # on any request with a body
```

The `Authorization` header goes on every request. He does not have to track down a real token, because the runtime injects the bearer value and a placeholder is fine. `Content-Type: application/json` is added whenever the request has a body, such as a `POST` that submits a query.